Every Mintlify site comes with an MCP server, which is the connection that lets Claude search that site's documentation. A company that publishes its docs on Mintlify, a knowledge platform for documentation and internal knowledge, can therefore let its users search those docs from Claude while they work. Mintlify's Claude Marketplace listing names this capability "Docs in Claude".